**Q: I'm scripting a reorg of our Zoom IQ team hierarchy: new teams, renames, shuffling people and managers. What does the team write scope cover?**

The classic OAuth scope `iq_team:write:admin`, described as "team resource read&edit", covers that work. The Zoom plugin's `classic-scopes.md` reference in anthropics/knowledge-work-plugins associates it with twelve APIs. For structure there are Create Team, Delete Team, Update Team name and Move team to new parent. For people there are Assign Team Members, Unassign Team Members, Assign Team Managers and Unassign Team Managers. The last four handle access: Grant additional access to current team, Grant additional access to target teams, Remove additional access from current team, and Remove additional access from target teams.